Eager input streaming (`"eager_input_streaming": True` on a Claude API tool) removes server validation, so bad tool JSON reaches the Python SDK, where it takes one of three forms. JSON that cannot be parsed at all raises `ValueError` from the stream iterator. Input cut short by the token limit parses as a valid partial object, and `stop_reason == "max_tokens"` reveals it. Malformed JSON can parse silently into a truncated or mistyped object, which only validation of `block.input` on the `tool_use` block will expose.